**Where authorization lives for non-human identities in the Claude API**

In a Claude API organization, authorization for a workload's identity sits on the workload identity federation rules that reference that identity. The identity being referenced is just a name together with the organization it belongs to. That named non-human identity is the service account, created by the beta endpoint `POST /v1/organizations/service_accounts`. Someone looking for a workload's authorization should look at the federation rules that target its service account.